**A model scored high on a science benchmark. Can I assume it's good at my science?**

*My work is mostly data analysis, and the score looked impressive.*

No. A benchmark is a standard test for AI models, and its score reflects only what that test covers. AI Fluency for Scientists (beta), a Claude Academy course, advises finding out what a benchmark tests before you trust its score. Science benchmarks differ: GPQA tests expert knowledge through multiple-choice questions, SciCode tests writing research code, and BixBench tests analyzing data. A high GPQA score is therefore evidence about expert knowledge, while BixBench is the one of those three that tests data analysis. Check which benchmark produced the number that impressed you.